Whether your application must handle a `tool_use` block itself depends on which Anthropic-defined tool Claude called through the Claude API. Tools that your code carries out locally are called client-executed, and bash and the text editor belong to that group. Tools that run on the server side are called server-executed, which describes web search and code execution. A Go program that enables bash or the text editor therefore needs its own handling for those calls.